AnythingMCP, the Claude marketplace plugin that turns APIs into tools Claude can use, includes ready-made connectors for messaging and social platforms and for open data. The messaging and social group on its listing contains Telegram, WhatsApp Business, Discord, Reddit, Pinterest and LINE. The open-data group contains Deutsche Bahn, Destatis, Handelsregister, OpenPLZ, Companies House, Nominatim and NINA. These are among the plugin's 180+ one-click connectors.